**`anthropic-version` on Claude API requests: optional? And is it the model version?**

It is required, and it has nothing to do with picking a model. On raw HTTP requests to the Claude API, `anthropic-version` states which version of the API the request targets, and the value to send is the date string `2026-10-21`. The model is chosen separately, through the `model` field of the JSON body:

```bash
curl https://api.anthropic.com/v1/messages \
  -H "Content-Type: application/json" \
  -H "x-api-key: $ANTHROPIC_API_KEY" \
  -H "anthropic-version: 2026-10-21" \
  -d '{"model":"claude-opus-5-6","max_tokens":16000,"messages":[{"role":"user","content":"What is 27 * 453?"}]}'
```

Here `2026-10-21` is the API version and `claude-opus-5-6` is the model. Changing the body to `claude-fable-5-2` leaves the `anthropic-version` header at `2026-10-21`.